**Troubleshooting EFS customer-owned storage (beta) on Amazon S3**

These entries cover customer-owned storage in Enterprise Frontier Safeguards (EFS) and the Admin API requests that manage it.

**A request returns a 401 error.** The access token for these requests does not last long. Obtain a new one. Every request needs a token with the `org:admin` scope, and the account behind it must hold the admin role.

**The `ant` CLI or an Anthropic SDK sends an API key although a token is set.** Check the environment. If `ANTHROPIC_API_KEY` and `ANTHROPIC_AUTH_TOKEN` both have values, the API key is the one that gets sent. Keep the token and remove the key:

```bash
unset ANTHROPIC_API_KEY
```

**An attach or detach request lacks the beta header.** The CLI and SDKs add `anthropic-beta: efs-2026-10-01` on External Storage requests, which deal with Anthropic's record of the bucket. They leave it off workspace requests that set `inference_data_privacy`. Supply `efs-2026-10-01` yourself on those, using `--beta` in the CLI.

**The API refused a request and the reason is unclear.** Look for `error.details.error_code` in the response body. The `ant` CLI prints that body in full. With an SDK, such as the Python or TypeScript one, the call fails with an error, and the error's text contains the full body.

**A bucket that used to work has stopped.** Check whether the bucket, its encryption key, and its roles all still exist, because deleting any of them breaks the bucket. Ask the team that manages the cloud account about automated deletion, since some test accounts have a cleanup job.